Anyone who wants to be able to explain how large language models and generative AI work, including their main capabilities and where their limits lie, can learn this in an open online course on Claude Academy. The topic is taught together with skills for effective, efficient, ethical, and safe collaboration with AI. The course is called "AI Fluency: Framework and foundations."